A discovery biology department head must choose who tries a new AI pilot first. His instinct is to pick only the enthusiasts and leave out the senior scientist who questions everything.

Anthropic's Enterprise AI Transformation Guide for Life Sciences advises a different mix. In Days 1–30 of its 90-day pilot roadmap, the groundwork month called "Start and scaffold," an organization recruits its first users and champions from respected scientists and regulatory specialists, "including a few thoughtful skeptics." These people get a direct line to the project team.

Following that advice, he invites well-regarded researchers, adds regulatory specialists, includes the questioning senior scientist and makes sure that each can reach the project team directly. The champions matter again in Days 61–90, when the roadmap seeds a center of excellence with them.